An edit gets refused, and no prompt to prove a domain appears: on a Linked billing app (Claude Platform OAuth, beta), that combination points to the **In review** status. During Anthropic's review, the Claude Console accepts a change only when your organization has already proven the domains behind the homepage and every non-local redirect URI. Local means `localhost`, `127.0.0.1`, or `[::1]`. The fix for an unproven domain is to hold the move until the review ends. An app in testing is treated more loosely, because the Console looks for proven domains there only when you publish.